**Which command killed the session?**

After a bash session dies mid-task, a developer using the Claude API bash tool (`bash_20250124`) wants to know the last thing it tried to run. The answer is available only if the command was written down ahead of execution, since a hung or session-breaking command never reaches a later logging step. Recording the command first and the output upon completion covers this case, provided no command bypasses the recording. The design is a single audit wrapper around all command execution.